Rafael leads a small team that is building a ticket booking service on Amazon's cloud. Before anyone writes code, he has to pick a database that suits the traffic they expect, lay out the tables, and plan how the data will move over from an older system. He wonders whether Claude can be given specific help for this kind of work.

The Claude plugin marketplace on claude.com lists a plugin called Databases on AWS. Its listing describes it as "Expert database guidance for the AWS database portfolio" and names four kinds of work: designing schemas, executing queries, handling migrations, and choosing the right database for a workload. Three of these match Rafael's list directly. He finds the plugin at claude.com/marketplace/plugins/databases-on-aws, where the page has an Add to Claude link.